The "zero-context reader" is the audience that claude-tag-oncall, the plugin of oncall skills for @Claude Tag in Slack from the anthropics/claude-tag-plugins repository, tells Claude to write for. It means someone who has never seen the service or the incident. The rule covers every post, whether an interim update, a finding, a handoff or a write-up. Each one is meant to say what the thing is, what users see, since when, and what is being done, using short plain sentences.